Tomás builds backend services and keeps Docker Desktop open all day for his test databases. One morning Claude Code can't connect, so he runs the usual test from the same shell:

```bash
curl -I https://api.anthropic.com
```

The command succeeds, which tells him the API host is reachable. A passing `curl` alongside a failing Claude Code usually points to something between the runtime and the network, not the network itself.

Container software is one candidate. Docker Desktop and similar container runtimes can intercept outbound traffic, and that can break Claude Code's connection even while `curl` gets through. The way to rule it out is direct: Tomás quits Docker Desktop, along with any similar container runtime he has running, and retries his request in Claude Code. If it still fails with them closed, he can look for the cause elsewhere.